Node.js 22.19 or later is a requirement for inspecting a Python MCP (Model Context Protocol) server in the browser, even though the server code is Python. The requirement comes from version 2 of the MCP Inspector, the debugging and testing interface included with the Python MCP SDK. Version 2 is the one now launched by the `mcp dev` command, as in `mcp dev mcp_server.py`.